A data engineer at a logistics firm, Tomasz, processes shipping notes in large overnight jobs. He cares only about the limits on that bulk work and does not want entries for models or file uploads in his Terraform output.

The `anthropic_workspace_rate_limits` data source in the Anthropic Terraform provider (public beta) takes an optional String argument, `group_type`, which filters the results by group type. A group is the API, tool or model family that a set of limits applies to. Six values are accepted: "batch", "files", "model_group", "skills", "token_count" and "web_search". Since "batch" stands for the Message Batches API, Tomasz picks that one alongside the required workspace ID:

```hcl
data "anthropic_workspace_rate_limits" "overnight" {
  workspace_id = var.workspace_id
  group_type   = "batch"
}
```